`output_config.effort` sets the effort level in a Claude API request, and changing it can invalidate the messages prompt cache. On some models the effect reaches further, to the tool and system caches as well. One case does not count as a change: sending the default effort value explicitly is treated the same as omitting the field.